An office IT administrator, Grace, needs to install new software on the 12 tablets mounted outside her company's meeting rooms. Each installation takes about a minute. She has heard that Claude Code allows five minutes for MCP tools on a server reached at a URL over HTTP, and she assumes that a 12-minute job is impossible in one call.

The five minutes are Claude Code's default idle timeout for HTTP, and that timeout doesn't cap a tool's total running time. It caps only the stretch between progress updates, the short messages a tool sends to say how far along it is. If the tool reports after each tablet, an update arrives about once a minute, the wait restarts every time, and all 12 minutes can pass in one call.

This holds for Claude Code. The Claude app limits total time: four minutes for a remote MCP server on web and desktop.